**Q: We're arguing about whether to script every Claude call ourselves or let Claude drive. What should settle it?**

How well you understand the task. Scripting the calls as a predetermined series of steps is called a workflow, and giving Claude a goal and tools so it finds its own way is called an agent. The choice between them comes down to your own knowledge of the problem.

If your team can picture the exact steps Claude should take, or your app's UX limits users to a set of tasks, build a workflow. If you aren't sure exactly what task or task parameters Claude will be given, build an agent.